`Fallbacks` exists in two places in the Anthropic C# SDK, and the list of refusal fallback models is written differently in each. On the beta messages request (beta `server-side-fallback-2026-07-01`, documented only for the Claude API and Claude Models on Google Cloud (Anthropic managed)), the list has to be wrapped in `new(...)`, since a bare `[...]` does not compile:

```csharp
Fallbacks = new([new("claude-opus-4-8")]),
```

On `BetaRefusalFallbackHandler`, which is set on the client, the collection expression is assigned directly:

```csharp
new BetaRefusalFallbackHandler { Fallbacks = [new("claude-opus-4-8")] }
```

Server-side, `claude-sonnet-5-5` and `claude-sonnet-5-6` requests may not list `claude-opus-4-8`.